**Validating TRES Finance balances against DeBank: an introduction**

The TRES Finance plugin is the official plugin of TRES Finance for Claude Code, and it is listed in the GitHub repository anthropics/claude-plugins-community. Its subject matter is blockchain accounting workflows, ledger management and transaction analysis. One of the skills it bundles is `tres-asset-balance-validation`.

That skill checks the wallet balances recorded in TRES Finance against DeBank, an outside source of wallet token and DeFi data. The result is a discrepancy report, delivered in two formats: an interactive HTML file and a PDF.

The comparison works wallet by wallet and asset by asset. For each EVM wallet, the skill compares token amounts, and the tokens underlying DeFi positions are part of the comparison. Its findings fall into six kinds:

- matches
- minor differences
- major discrepancies
- missing assets
- untracked tokens
- unmatched positions

Coverage is limited to EVM-compatible wallets, a restriction that the skill attributes to a limitation of DeBank. A TRES wallet is validated only when three conditions hold together: its address has the `0x...` form, it is on an EVM platform, and its `isExchange` field is `false`. Three groups are skipped. Exchange accounts, which have `isExchange: true`, are left out. So are non-EVM wallets, such as those on Bitcoin, Tezos or Tron, and empty wallets that have no asset balances.